**`/plugin install telegram@claude-plugins-official`**

This command installs Anthropic's Telegram plugin, which links a Telegram bot to Claude Code through an MCP server. It is a Claude Code command, so the user first runs `claude` to start a session and then enters it inside that session:

```
/plugin install telegram@claude-plugins-official
```

In the plugin's quick setup, this is the second step, coming after the bot has been created with @BotFather.